When functions in a project lack comments, or existing docs need updating, Claude Code can take the work from discovery through review. State the format up front, such as JSDoc or docstrings, and direct attention to complex logic, interfaces and public APIs. Have Claude locate the gaps first, then write the comments:

```text
add JSDoc comments to the undocumented functions in auth.js
```

After that, ask it to enrich the result with context and examples, and finish by having it check the documentation against the project's standards.